**Q: Build versus buy: did Cyera think about wrapping Claude Code itself before going with Cowork?**

It did. According to Anthropic's case study, Cyera's team considered building its own wrapper around Claude Code, an app it would maintain and push to employees' laptops. It also surveyed the open-source projects appearing around agentic AI. Everything it found required an engineer at the keyboard: the interfaces made sense to someone who already knew what a cron job was, and at the time little else was built for business users. Cyera chose Claude Cowork. VP of AI Steve Klementowski explained, "We knew we wanted a general-purpose agentic tool so that people could solve their own workflows," and Cowork offered that capability in an approachable interface.